**Pointing a government requester to the customer first**

A government agency that comes to Anthropic for data on a business may be asked to approach that business first. Anthropic generally makes this request when the data being sought concerns an API customer or an enterprise customer, so that the customer is the first point of contact. The referral is a general practice, not an absolute rule, within Anthropic's policy for handling governmental requests for user information.